Claude in Chrome transcripts, which the Compliance API's local session endpoints return in beta for Claude Enterprise organizations, bring browser work into an organization's compliance review. Anthropic described the effect in its September 18, 2026 changelog: "Work people do with Claude in the browser can now be part of the same compliance review as Cowork and Claude Code."